One URL shows up in three places when an Okta service app federates to the Claude API: `https://api.anthropic.com`. It is entered as the audience on the Okta custom authorization server, it appears in `match.audience` of Anthropic's example federation rule, and it ends up inside every access token that the server issues. Anthropic compares the token with this fixed value during Workload Identity Federation, and the claim being validated is `aud`.